**What do `roles` and `source_type` mean on a Compliance API group? I see IDs in one and `scim` in the other.**

`roles` holds the IDs of the roles assigned to that group. They match the IDs that List Compliance Roles returns, so you can join on them to get each role's name. `source_type` records where the group came from: `scim` means it was synced from an external identity provider through SCIM (System for Cross-domain Identity Management), while `direct` means someone created it manually in claude.ai. The record also includes `id`, `name`, `description`, `created_at` and `updated_at`:

```json
{
  "id": "rbac_group_01P9qRsTuVwXyZa2BcDeFgHjK",
  "name": "Engineering",
  "description": "Engineering team members",
  "source_type": "scim",
  "roles": ["rbac_role_01N2pQrS8tUvWxYz5AbCdEfGh"],
  "created_at": "2025-06-01T10:00:00Z",
  "updated_at": "2025-06-15T14:30:00Z"
}
```